**Can thinking make the `*_tokens_details` fields fill in?**

*I enabled thinking on `claude-sonnet-4-6` with `extra_body={"thinking": {"type": "enabled", "budget_tokens": 2000}}` in the OpenAI Python SDK, expecting a split of the output tokens. Nothing appeared.*

Enabling thinking won't change that. The Claude API's OpenAI SDK compatibility layer provides no detailed token breakdown, for Claude Sonnet 4.6 or any other Claude model: `usage.completion_tokens_details` and `usage.prompt_tokens_details` are always empty. Remove any logic that expects values inside them. For accounting, rely on `usage.prompt_tokens`, `usage.completion_tokens` and `usage.total_tokens`, which are fully supported. The compatibility layer's response also leaves out Claude's thinking itself, whereas the native Claude API can return summarized thinking.